# Support reply: getting a Claude Fable model into PHP and Rust services on Amazon Bedrock

> We want Claude Fable 5.2 in our PHP site and our Rust indexer. Both use the Messages API on `bedrock-mantle`. Which model ID do we send?

Amazon Bedrock offers Claude Fable 5.2 solely on its other endpoint, `bedrock-runtime`, so your current clients have no ID to send for it. The two endpoints serve different sets of Claude models. AWS documents the mapping on the page "Endpoint availability by models", which is worth checking whenever a version seems absent.

To stay on `bedrock-mantle`, choose Claude Fable 5.1 (`anthropic.claude-fable-5-1`) or Claude Fable 5 (`anthropic.claude-fable-5`). Any Amazon Bedrock customer may use either one.

In PHP, `MantleClient` takes the region as `awsRegion`, and `create()` takes named arguments:

```php
use Anthropic\Bedrock\MantleClient;

$client = new MantleClient(awsRegion: 'us-east-1');

$message = $client->messages->create(
    model: 'anthropic.claude-fable-5-1',
    maxTokens: 1024,
    messages: [['role' => 'user', 'content' => 'Write a tagline.']],
);

echo array_find($message->content, fn ($block) => $block->type === 'text')->text;
```

Rust passes the same three values by position, in the order model, messages, max tokens:

```rust
use anthropic::{
    platforms::bedrock_mantle,
    types::messages::{MessageCreateParams, MessageParam},
};

let client = bedrock_mantle::ClientBuilder::from_env()
    .region("us-east-1")
    .build()?;

let question = MessageParam::user("Write a tagline.");
let params = MessageCreateParams::new("anthropic.claude-fable-5-1", [question], 1024);
let message = client.messages().create(params).await?;
println!("{}", message.text());
```

PHP searches the content array for the first block whose type is `text`, while Rust obtains the reply from `message.text()`.